Proactive ideas an advisor might raise at a review meeting include insurance gaps, a beneficiary review, 529 funding, planning for required minimum distributions and qualified charitable distributions (RMD/QCD), a Roth conversion, tax-loss harvesting and rebalancing. A household member reaching or nearing an age milestone counts as one too. In Anthropic's Claude for Financial Advisors plugin, the `/pre-meeting` skill collects these under the prep doc heading Planning Opportunities.